**One request too many**

To verify a logged event, a dog-walking app's script makes two calls: one for the proof and another to learn how large the log currently is. The author wonders whether the second call is needed.

The inclusion proof response already answers that. In the beta transparency log for Access Transparency, a checkpoint is a signed statement of the log's origin, tree size and root hash. `GET /v1/compliance/transparency_log/inclusion` on the Compliance API returns four fields:

- `type` is always `transparency_log_inclusion_proof`.
- `leaf_index` repeats the position you asked for.
- `hashes` holds the audit path.
- `checkpoint` is a string containing the latest signed checkpoint.

That `checkpoint` carries the tree size, and it is the one the proof verifies against. The script should take the size and root hash from this string when it checks `hashes`.